If Claude can't produce an Excel, Word, PowerPoint, or PDF file, or run code, in a chat about bank spending, the cause may be that it has used linked accounts there. Tables, text, and plain text files like .csv remain possible. Such a chat is also set apart in other ways: by design nothing from it goes to memory, Claude doesn't search it later, and neither its content nor its title shows up in the monthly recap. These limits follow from Personal Finance, Claude's US-only beta on Pro, Max, and Ultra plans.